HIPAA eligibility is absent across every sub-feature of Claude Managed Agents. The "not eligible" status is set for Managed Agents as a whole, so it reaches each of its parts. One of those parts is the research preview capability in which Claude reviews past sessions and writes a cleaned-up copy of an agent's memory store, known as dreams.